Whether Claude could move crypto funds is a natural question before connecting it to accounting software, and for the Breezing connector the answer is that it cannot. Signing transactions and transferring assets are outside what Breezing is able to do. The two routes by which Breezing reads blockchain and exchange data are public addresses and exchange keys that are read-only.